# Incident review: an executor upgrade to Claude Sonnet 5.6 broke every advisor request

**Background.** A browser-automation agent used the advisor tool (beta) on the Claude API. In this tool the executor, set in the request's top-level `model` field, does the task and consults an advisor, set in the tool definition's `model` field. The agent ran Claude Sonnet 5.5 in both roles.

**Trigger.** A configuration change raised the executor to `claude-sonnet-5-6` and left the Python tool definition alone:

```python
tools = [
    {
        "type": "advisor_20260301",
        "name": "advisor",
        "model": "claude-sonnet-5-5",
    }
]
```

**Symptom.** Requests returned `400 invalid_request_error`, and the error named the executor and advisor pair.

**Cause.** Claude Sonnet 5.5 advises Sonnet 5.5, Sonnet 5, Sonnet 4.6, Opus 4.8, Opus 4.7, Opus 4.6, Haiku 5.5 and Haiku 4.5 executors. Sonnet 5.6 is outside that group.

**Failed first fix.** The on-call engineer tried `claude-opus-4-8` and got the same kind of error. Opus 4.8 and Opus 4.7 (`claude-opus-4-7`) advise seven executors: Opus 4.8, 4.7 and 4.6, Sonnet 5 and 4.6, and Haiku 5.5 and 4.5. They are rejected for Sonnet 5.5, Sonnet 5.6, Opus 5, Opus 5.5, Opus 5.6 and all listed Fable and Mythos executors.

**Resolution.** The advisor was changed to `claude-sonnet-5-6`, which is accepted by Sonnet 5.6, 5.5, 5 and 4.6, Opus 4.8, 4.7 and 4.6, and Haiku 5.5 and 4.5. A rollback of the executor to Sonnet 5.5 therefore remains valid.

**Follow-up.** The team now reviews both `model` fields in one change. A move of the executor to Opus 5, 5.5 or 5.6, or to a listed Fable or Mythos model, will need another advisor, because none of those accepts a Sonnet model.